**Advisor shutoff on Claude Platform on AWS and Claude Models on Google Cloud**

The deprecated Claude Code advisor, the second model that Claude consults at key moments of a task, turns off on January 20, 2027 UTC on Claude Platform on AWS and on Claude Models on Google Cloud (Anthropic managed). That shutoff applies with Claude Code v2.1.353 or later. Anyone running an earlier version who wants to stop using the advisor has to turn it off themselves.